**Q: Our admin typed something into a Tenant ID box while setting up an MCP server's managed authorization. What is it for, and does it show up in the activity feed?**

It appears as `partner_tenant_id` on the Compliance API's `mcp_server_managed_auth_updated` activity. The value is your organization's tenant ID at the connected service behind the MCP server, as an administrator set it in the Tenant ID field of the server's managed authorization setup, after the change.

With Claude-issued auth (`managed_auth_mode` "claude"), the tenant ID is included in identity assertions so that the connected service can route them to your organization's tenant. The field is null when no tenant ID is set, and that is always the case in other modes, such as IdP-managed auth ("sso").